An isolated container, VM, or dev container with no internet access, where Claude Code can't harm the host system, is the only kind of place to run Claude Code with most prompts and safety checks switched off. The permission mode that does this is `bypassPermissions`. Under it, tool calls go through right away, even writes to protected paths (the locations that hold repository state and Claude's own configuration).